**I changed `content_mode` on my Claude SDK client, but my Managed Agents turn spans still have no messages. What am I missing?**

The SDK client's `content_mode` has no effect on spans emitted by the Claude API, and `anthropic.session.turn` is an API span. What controls its content is the Content mode of your telemetry destination, the OTLP endpoint registered in the Console under Settings > Telemetry destinations. When that mode is Full content rather than Metadata only, turn spans carry `gen_ai.input.messages` and `gen_ai.output.messages`. The system prompt shows up less often: `gen_ai.system_instructions` is attached to the first turn of a thread (one agent's conversation inside the session). This tracing is in beta, so attribute names can change between versions.